**Q: My MCP tool shows a chart inline in the chat. I assumed it has to wait for the user to click something like "Done" before Claude carries on. Is that how display widgets are supposed to work?**

No. The `build-mcp-app` skill in Anthropic's `mcp-server-dev` plugin says not to block on widget results for read-only tools. In an MCP app, which is an MCP server that also serves interactive widgets rendered in the conversation, a widget that only displays data, such as a chart or a preview, shouldn't require a user action to complete. The skill's advice is to return the display widget and a text summary in the same tool result. With the summary in hand, Claude can continue reasoning without waiting for the user to interact with the chart.